**Same product, two kinds of Claude calls: how do I split them?**

*Our app has a chat window, and it also re-summarizes old conversations overnight. A teammate says to decide by request size. Is that the rule for the Batch API?*

Size isn't the test. Ask whether anyone is waiting on the response. A user watching the chat window is waiting, so those requests stay on the interactive path. Nobody is waiting for the overnight summaries, so they belong on the Batch API, which takes 50% off every token and returns results any time within 24 hours.

Apply that question to each request type in your app: no one waiting means batch, and someone waiting means interactive. One limit to check first is that batching doesn't combine with fast mode, message threads, or Claude Managed Agents sessions.